**Minimum config for Claude's web search tool on Vertex AI?**

You need a schema object, meaning a small dictionary that describes the tool. The Claude Academy course "Claude with Google Cloud's Vertex AI" lists three required fields, which are `type`, `name` and `max_uses`. In Python it looks like this:

```python
web_search_schema = {
    "type": "web_search_20250305",
    "name": "web_search",
    "max_uses": 5
}
```

The `type` is `web_search_20250305`, the `name` is `web_search`, and `max_uses` caps the number of searches Claude can perform, set to 5 in this example. Include the object in the tools list of your request. No search implementation is needed from you, because Claude runs the search process itself.